**AWS Secrets Manager in the Claude apps gateway AWS example**

AWS Secrets Manager holds three secrets in the AWS example deployment of Claude apps gateway, the private endpoint that Claude Code sessions use to reach Claude models. They are:

- the JWT signing key
- the OIDC client secret, which belongs to the OpenID Connect sign-in with your identity provider
- the Postgres URL for the Amazon RDS for PostgreSQL store

The gateway reads these values from Secrets Manager.